**Q: No write access this session. What does Claude for Manufacturing do with a record it can't save?**

It prints the whole thing. In the Claude for Manufacturing plugin, a record is a handoff to another skill or a store, such as a register row or a supplier bid record. Normally a skill saves the full record and shows only a short table of decision fields. When the record cannot be saved because the session has no write access, the plugin's shared reply rules tell the skill to print it in full, as a table and not as a code block. The table is marked "not stored — paste this back next time".